**Q: What's `ghe_webhook_signature_invalid`?**

It is an activity type in the Compliance API feed (`GET /v1/compliance/activities`) meaning that webhook signature validation failed. GHE stands for GitHub Enterprise. The record is a `GheWebhookSignatureInvalid` object, and it carries an `actor` plus a `ghe_configuration_id` string, which tells you which GHE configuration the failure is tied to. Its optional fields include `id`, `created_at`, `organization_id` and `organization_uuid`. To list just these failures, filter by type:

```
GET /v1/compliance/activities?activity_types[]=ghe_webhook_signature_invalid
```

A page can hold fewer than `limit` activities while `has_more` is `true`, so continue paging until `has_more` is `false`.